To see who belongs to an organization, a developer working with Anthropic's organization API sends a GET request to `/v1/organizations/users`. That request lists the members of the organization, unlike the lookup of one member, which goes to `/v1/organizations/users/{user_id}`. The operation that performs this listing is called List Users, and it belongs to the Users group of endpoints.